The marketing manager of a small chain of dental clinics hears from a new patient that a chatbot recommended a competitor first. He wonders what such assistants say about his clinics and whether people find them through search.

The Anry plugin for Claude, made by Flowganise Pty Ltd, addresses both questions according to its marketplace listing. Beyond connecting Claude to a website and its ads, Anry covers what AI assistants answer about a business and how the business is found on Google. The listing adds that this comes with the playbooks Anry's own analysts reason from.

The manager adds Anry through the Add to Claude button on its page in the Claude marketplace. He can then ask Claude about the two subjects that the listing names: the answers AI assistants give about his clinics, and how the clinics are found on Google.